**Where is the SDK method for enrollment links on Claude Platform on AWS?**

*Our services are a mix of Python, TypeScript and Go, plus some CLI scripts. I can't find the method that creates a Verification Portal enrollment link for a user profile on Claude Platform on AWS.*

Look in the beta namespace. On Claude Platform on AWS the link comes from `POST /v1/user_profiles/{id}/enrollment_url`, a call that requires the `anthropic-beta: user-profiles-2026-08-18` header, and the Anthropic SDKs and CLI expose it under these names:

- Python: `client.beta.user_profiles.create_enrollment_url()`
- TypeScript: `client.beta.userProfiles.createEnrollmentURL()`
- Go: `client.Beta.UserProfiles.NewEnrollmentURL()`
- CLI: `ant beta:user-profiles create-enrollment-url`

The casing varies by language, and Go's method begins with `New` where the others use `create`. The returned `url` is what your end customer opens to link their profile to their Anthropic organization.